**Q: No written AI policy at our firm yet. Can Claude for Legal draft one, and help later when the rules or our habits change?**

The `ai-governance-legal` plugin covers both stages. `/ai-governance-legal:policy-starter` drafts a firm AI usage policy from published model policies, adapted to your practice profile, which is the file describing how your practice works. The plugin's `cold-start-interview` command learns your AI governance practice and is the first thing to run.

Later, `/ai-governance-legal:policy-monitor` keeps the AI policy current with practice, and `/ai-governance-legal:reg-gap-analysis` diffs a new AI regulation against your governance posture. There is also a `matter-workspace` command that manages practice-level matter workspaces. Whatever these commands produce is a draft for attorney review.